Nightly stock reconciliation at a bicycle-parts wholesaler stopped working properly the morning after its agent servers were updated. The team runs self-hosted Claude Managed Agents and has spent two days without finding a fix.

This is the case that a rollback is for. A rollback takes the deployment from the new release back to the old release, meaning the one that ran before the upgrade, and it is meant for an upgrade that causes a problem the team can't fix.

One question comes first: did the upgrade complete? The wholesaler's did, and the trouble appeared afterward, so rolling back fits. Had the upgrade itself failed, the first move would be to troubleshoot the upgrade, since it might still be possible to finish it.